The support agents at Lena's company mostly ask Claude quick questions, and she has been telling each new hire to turn the thinking down by hand. She'd like the usual model to open at a lighter setting without touching the other models.

Claude Desktop on third-party (3P) has a key for this, `defaultModelEffort`. It sets the effort level, meaning how much thinking goes into a response, that the default model starts at in place of its recommended level. Every other model keeps its recommended level.

```json
{
  "inferenceModels": ["claude-sonnet-5", "claude-opus-5"],
  "defaultModelEffort": "low"
}
```

Here the first entry, Claude Sonnet 5, is the default model, so only its starting level changes. If Lena names a level that the default model doesn't offer, or one above its `maxEffort` cap, the model starts at the nearest lower level it offers.